Which phases has a workflow run declared? In the Claude Managed Agents beta, the answer comes in the event that reports the run's creation, which lists them in `phases` next to the run's `name`, `description` and `workflow_run_id`. That event is `workflow_run.created`, and sessions stream it if dynamic workflows are turned on for their agent. A client can expect a status event for the run afterward, but it should not wait on one unconditionally, because an interrupt can mean that none follows.